When a restaurant replaces its seasonal menu, the ordering assistant's back office should show details of the old menu PDF and then remove it. The developer has the file's ID saved from the upload. The Claude Files API has an operation for each step, and in the Python SDK both take the `file_id`:

```python
client = anthropic.Anthropic()

file = client.files.retrieve_metadata(file_id)
print(file)

client.files.delete(file_id)
```

The `retrieve_metadata` method retrieves information about that one file, so there is no need to list everything and search. The `delete` method deletes the file from your workspace, the scope in which uploaded files are accessible. Deleted files cannot be recovered, which is a reason to show the manager the file's information first. Files also can't be modified after upload, so the new menu is uploaded as a new file.